Auto mode is the mode that conversations start in by default in the Claude Code extension for VS Code on v2.1.283 or later. In auto mode, when you ask for a change such as fixing the typos in the open file, Claude makes the edit without asking you first. If you would rather approve each edit before it is made, switch to Manual mode.